A language-learning app is about to migrate its Claude-powered conversation partner to a newer model, and the product owner hopes for a gain of roughly two points on the team's quality score. In a small trial run with nothing changed, the score already wandered by about six points between repeats.

That wandering is the noise floor, the movement in an eval's score that occurs without any real change to the app. For an app on the Claude API, the noise floor from the pilot run is placed side by side with the improvement the developer hopes to detect, and this happens before money goes into a full run.

Here the two numbers are six and two. Seeing them together tells the team in advance that the hoped-for gain is smaller than the eval's own variation, while the only spending so far is the pilot.